# Design note: where Claude web search runs and what data retention applies

Three questions shape a deployment of Claude's web search tool: the platform, the model and data retention. All three interact with dynamic filtering, the feature in `web_search_20260209` and later where Claude runs code to filter search results before reading them.

**Platform.** The Claude API, Claude Platform on AWS and Claude Models on Google Cloud (Anthropic managed) support dynamic filtering, as do Microsoft Foundry deployments hosted on Anthropic. Outside that case, Microsoft Foundry is listed with basic search only. Claude Models on Google Cloud (Google managed) provides just the basic `web_search_20250305` tool.

**Model.** Claude Mythos Preview has its own platform list: it supports web search on the Claude API, Claude Models on Google Cloud (Google managed), and Microsoft Foundry. For any model, the Models API field `capabilities.server_tools.web_search.supported` reports whether web search is accepted, and it can be read before a request is sent.

**Data retention.** The web search tool is eligible for Zero Data Retention (ZDR), with restrictions that apply to Covered Models. The version matters, however. Because they use dynamic filtering, `web_search_20260209` and later versions are by default not eligible for Legacy ZDR, EFS ZDR or HIPAA readiness. Dynamic filtering is switched off by setting `allowed_callers` on the tool:

```json
{
  "type": "web_search_20260318",
  "name": "web_search",
  "allowed_callers": ["direct"]
}
```

With `"direct"`, Claude calls web search itself instead of calling it from code execution, and the results are not filtered by code first.